Running outreach for a dozen clients, an agency owner has to process long lead lists without letting costs swallow her margin or quality slip. She looks for what heavy users of Clay, the sales outreach platform, chose when they faced the same trade-off. Anthropic's case study reports that once Claude was added, Clay users quickly embraced the model family, and Claude 3 Haiku in particular, for its balance of cost-effectiveness and quality. Clay Software Engineer Adam Eldefrawy gave the reason in terms of volume: "You can scale and do a lot more volume on Haiku a lot more cheaply than any other model." He also said Clay's most advanced users were really excited when Claude shipped.